**A Claude Code task set for :07 and :37 that fires at :13 and :43**

Suppose a session-scoped task in Claude Code uses the cron expression `7,37 * * * *` yet runs at 13 and 43 minutes past each hour. Its runs are 30 minutes apart, so its delay falls between 0 and 15 minutes, and here it is 6. That steady offset is jitter: evenly spaced recurring tasks keep one constant delay, even in an idle session. A schedule with uneven gaps, like `:00` and `:15`, can instead be late by a different amount at each. Rescheduling to another minute shifts the time without removing the delay.